Pasting the full contents of a big file into Claude Code adds all of it to the request, and large pasted content is one of the common reasons a request exceeds the API's 32MB limit and fails with `Request too large`. Letting Claude read the file in chunks avoids this. To make that possible, mention the file by its path rather than pasting it.